**Q: A video I'm following says to click "Connect" in the MCP Inspector, but I've looked everywhere and there's no such button. What am I missing?**

The video shows version 1 of the MCP Inspector, while `mcp dev` in the Python MCP SDK now starts version 2. In version 2, your server appears as a card, and you connect by turning on the switch on that card. The switch takes the place of the "Connect" button that version 1 had. After you turn it on, go to the Tools tab to see and test the tools your MCP server provides.